**Q: Why does a Zoom Meeting SDK bot need retry logic to get into a meeting when an RTMS bot doesn't?**

The difference comes down to who has to be present. The Zoom plugin in Anthropic's knowledge-work-plugins repository compares the two bot types. It says a Meeting SDK bot authenticates with a JWT plus an OBF token and needs the owner to be present, so it marks retry logic as "Required (owner presence)". An RTMS (Real-Time Media Streams) bot authenticates through a REST API trigger plus a webhook and has no dependency on participants. For that bot the comparison lists retry logic as "Not applicable (webhook-based)". The plugin's RTMS example does still retry its WebSocket connections and reconnect when they drop.